`mcp-tunnels-2026-06-22` is the value that must appear in the `anthropic-beta` header when a request goes to a Claude API endpoint such as `POST /v1/tunnels/{tunnel_id}/certificates` (Create Tunnel Certificate). The requirement comes from the Tunnels API, the research preview that the endpoint belongs to. No deprecation period is promised before this preview changes. In curl, the header is passed like this:

```bash
-H 'anthropic-beta: mcp-tunnels-2026-06-22'
```